An operations administrator has `AWS_REGION` and `AWS_PROFILE` exported in every shell. She runs `ant`, the official Claude Platform CLI, expecting it to reach Claude through her company's AWS setup, and it doesn't.

This is deliberate. Most AWS machines set those two variables for other reasons, so `ant` doesn't treat them alone as a request to use Claude Platform on AWS. Any one of these selects it:

- the `--aws-region` flag
- the `--aws-workspace-id` flag
- the `ANTHROPIC_AWS_WORKSPACE_ID` variable
- an AWS API key

She adds her workspace ID and checks the result:

```sh
export ANTHROPIC_AWS_WORKSPACE_ID=wrkspc_...
ant auth status
```

If AWS still isn't in use, something outranks it: `ANTHROPIC_API_KEY`, an auth token, a profile named with `--profile` and Google Cloud settings all take precedence over AWS settings.